**Hook events with no decision control**

`Setup`, `Notification`, `SessionEnd`, `PostCompact`, `InstructionsLoaded`, `StopFailure`, `Interrupt`, `CwdChanged`, `DirectoryAdded`, and `FileChanged` are the Claude Code hook events that have no decision control. A hook attached to one of these ten events can't use decision fields to block or steer what happens. They're used for side effects such as logging or cleanup.